# Self-check quiz: Safety Case files and the Safety Cases API

Background: a Safety Case lists flagged messages that Anthropic asks an organization to investigate. The Safety Cases API is a beta part of the Compliance API.

**1. Is the API the only way to read and answer a Safety Case?**
No. Anthropic can also write Safety Cases as files to a bucket in your own cloud account. Safety Case files are a second way to read and respond, and they reuse the API's field names with a handful of exceptions.

**2. A record contains `schema_version` and `derived_data_object_keys`. Where did it come from?**
A Safety Case file. Those two keys and `transcripts[].object_key` don't exist in the API.

**3. Another record contains `organization_id`. Where did that one come from?**
The API. Files carry neither `organization_id` nor `type`.

**4. A transcript entry has no `user_profile_id` key at all. Is it malformed?**
Not if it came from a file, which leaves the key out when there's no user profile ID. The API keeps the key and returns `null`, both when there's none and when the message is more than 28 days old.

**5. Anthropic sends a Safety Notice (one of its messages about cases or the organization) that names a case. Which `updated_at` does that move?**
The API's. A file's `updated_at` changes only when Anthropic writes the file.

**6. Your comparison script flags mismatched `created_at` values. Why?**
The API reports fractions of a second, such as `2026-11-23T18:42:07.106255Z`, while files report whole seconds, and a file's `created_at` can be slightly earlier.

**7. A file shows a closed case whose `status.reason` is `null`. Where is a reason guaranteed?**
In the API, where every closed Safety Case has a `status.reason`. Send `GET /v1/compliance/review/cases/{case_id}` to read it.